`CMA_with_mongodb_atlas.ipynb`, one of the Claude Managed Agents cookbooks, presents four retrieval patterns as liftable building blocks: vector, full-text, hybrid and graph. Beyond those patterns, it builds an end-to-end fraud-review agent with a human in the loop. In that agent, MongoDB Atlas plays two roles, acting as the system of record and as the audit backbone.